Who is actually building with Claude in Japan, India and Australia? What is taking off in each region, where are the gaps, and what ought to be built next? Anthropic's Code with Claude program put these questions to three builders whom it described as anchors of their local Claude communities, and it planned for them to compare what they see in their own scenes. The session carrying that billing was called "Same model, three different worlds: Japan, India, Australia".